**`/resume` on an SSH host and earlier Claude Desktop releases**

`/resume` lets a Claude Desktop user on Amazon Bedrock continue a Claude Code session saved on a Linux or macOS SSH host, starting with version 6.28899.6. Once a user has resumed a session this way, don't move that device back to an earlier Claude Desktop release. An earlier release starts the resumed session without the checks that Claude Desktop applies to such sessions.